After loading an operator's site, a ferry-timetable assistant answers Claude with the bare word "ok." The developer would like to pass along what was opened, including the page's title and address, in a proper format.

Claude's browser use tool (`browser_toolset_20260801`) defines a content block for this, `browser_state`, which sits inside a `tool_result`. It contains a `tabs` array, and each entry has four fields: `tab_id`, `title`, `url`, and `active`. The result of a `navigate` call uses it to report the tab that was loaded:

```json
{
  "type": "tool_result",
  "tool_use_id": "toolu_01NRLabsLyVHZPKxbKvkfSMn",
  "toolset_name": "browser",
  "content": [
    { "type": "text", "text": "Navigated to https://example.com/docs" },
    {
      "type": "browser_state",
      "tabs": [
        { "tab_id": "tab-1", "title": "Documentation",
          "url": "https://example.com/docs", "active": true }
      ]
    }
  ]
}
```

Because the assistant's own code runs the browser, that code fills in these values.